Organizations that want admin controls, usage analytics, the Analytics API and OpenTelemetry observability alongside Claude Cowork will find all four available on Anthropic's Enterprise plan. Cowork itself, which has Claude carry out multi-step tasks across a user's selected files and tools, is included in that plan. The Enterprise listing notes that usage limits apply.